Deadline entries for a law school clinic using Anthropic's legal-clinic plugin are kept in a YAML ledger at `~/.claude/plugins/config/claude-for-legal/legal-clinic/deadlines.yaml`. The clinic's jurisdiction, its practice areas, how many days ahead warnings fire and who the supervising attorneys are come from `~/.claude/plugins/config/claude-for-legal/legal-clinic/CLAUDE.md` in the same folder. The skill that reads the configuration and maintains the ledger is `/deadlines`, published in the claude-for-legal GitHub repository.